**The `format` field in test cases**

The `format` field belongs to each test case in a dataset used for code-based grading of Claude prompts. It specifies the output format expected for that particular task and holds one of three values: `"json"`, `"python"`, or `"regex"`. Update the dataset generation prompt, the prompt that produces the test cases, so that it includes this field.

```json
{
    "task": "Description of task",
    "format": "python"
}
```